A user hands an application an .xlsx budget and a .docx memo and expects answers from the Claude API. Each file first has to become plain text, and that text then goes straight into the content of the message. The extra step exists because these two formats are among the file types that the `document` block, which carries documents for citations, does not support.